**Q: I'm helping a table of people through Agent Battle and keep seeing Java trouble. What are the known errors and fixes?**

The `/cwc-setup` playbook in anthropics/cwc-workshops covers three. For `java not found`, install OpenJDK 21 and re-run `./setup.sh`. On macOS:

```bash
brew install openjdk@21 && sudo ln -sfn $(brew --prefix openjdk@21)/libexec/openjdk.jdk /Library/Java/JavaVirtualMachines/
```

On Linux:

```bash
sudo apt install openjdk-21-jdk
```

The other two appear when setup reports `server failed — see /tmp/mc-server.log`, so read that log. `Unsupported class file` means that Java is too old, and version 17 or later must be installed. `Address already in use` means that a stale Java process is holding port 25565, which the "Killing leftovers" part of the workshop's CLAUDE.md deals with.